What share of the company's Claude capacity has been allotted to the returns-chat team? An engineer at a furniture store plans to fetch the organization's numbers separately to work this out. That second request is unnecessary for any limiter the workspace overrides. In the default response of the Rate Limits API's workspace endpoint, `/v1/organizations/workspaces/{workspace_id}/rate_limits`, each limiter has an `org_limit` field holding the organization-level value for that same limiter:

```json
{
  "type": "requests_per_minute",
  "value": 1000,
  "org_limit": 4000,
  "source": { "type": "workspace" }
}
```

Here the workspace's override, `value`, is 1000 requests per minute against an organization value of 4000, or one quarter. The calculation needs a guard before dividing: `org_limit` is `null` whenever the organization has no configured limit for that limiter type. Calling the endpoint takes Admin API credentials.